`updateProvisionTemplateToDevice` is the Zoom Phone API operation summarized as "Update provision template of a device". It uses the PUT method on a `provision_templates` path beneath the device's own path. This differs from the call that updates the device itself, which uses PATCH directly on the device path. Both are listed under Phone Devices in the Phone reference of the Zoom plugin in Anthropic's knowledge-work-plugins repository.

```
PUT   /phone/devices/{deviceId}/provision_templates
PATCH /phone/devices/{deviceId}
```